**Q: My server entry in `mcp.json` has headers, timeouts and OAuth set up. If I pass `--header` to the MCP Inspector CLI for one run, I assume that throws away all the file's settings?**

It doesn't. A `--header` flag overrides only the file's headers, and only for that run. The timeouts and OAuth settings from the file stay in place.

More generally, when the MCP Inspector CLI takes its Model Context Protocol server from a file, the entry's per-server settings apply to the connection: headers, timeouts, OAuth, protocol era (legacy or modern) and roots.

```bash
mcp-inspector --cli --config ./mcp.json --server myserver --method tools/list
```

The CLI resolves those settings exactly as the Inspector's TUI (terminal interface) and web client resolve them.